`thread_unsupported_request` is a `400` error from the Claude API's Messages endpoint, `/v1/messages`. Under Legacy zero data retention (Legacy ZDR) and Enterprise Frontier Safeguards ZDR (EFS ZDR, in beta), the API blocks some requests that include `thread`, which is how a request uses message threads, and returns this error. Message threads are not ZDR eligible. To resolve the error, send the full conversation without `thread`.